**How to clear agent and skill warnings from a Claude Code project**

These steps handle two warnings that come from your own agent, skill, command and workflow definitions.

**Trim subagent descriptions**

```text
Agent descriptions are over the 15.0k-token limit (~16.2k tokens) · ask Claude to trim agent descriptions in .claude/agents/
```

Claude Code estimates the tokens in each custom subagent's name and `description` frontmatter, adds them up without counting the built-in agents, and warns above 15,000. You may see only the short form, `agent descriptions are too long`. Your agents all remain loaded in the meantime.

1. Remove agent files you have stopped using.
2. Edit the `description` frontmatter of the remaining files to be shorter, or ask Claude to trim them for you.

**Rename anything called `anthropic-skills`**

That name, along with any name starting with `anthropic-skills:`, belongs to skills synced from claude.ai. Claude Code refuses to load an item that takes it, whereas versions before v2.1.282 loaded skills and commands named this way.

1. Read the startup notice, which begins like `Not loaded: rename .claude/skills/anthropic-skills, then restart`. It states what to change for the first item refused.
2. If the notice ends in a count such as `· 2 more`, get the full list from the debug log. Claude Code keeps that log only in debug mode, so start it with `claude --debug-file <path>` and open that file.
3. Fix each item: rename the skill folder, rename the file or subfolder in `.claude/commands/`, edit the `name:` line in the frontmatter, or rename the saved workflow.
4. Restart the session.